**Zoom Video SDK, Flutter: what types exist for state, errors and session quality?**

Three kinds, according to the module map in the Zoom plugin, a partner-built Claude plugin in anthropics/knowledge-work-plugins. The map collects them under the heading "Models / enums", an enum being a type with a fixed set of named values.

For state, the Zoom Video SDK for Flutter has status enums in four areas: recording, live stream, network and device. For things that go wrong, the map lists error enums and failure reasons. The third kind is session quality/statistics objects, and this is the entry that answers the quality part of the question. The Zoom plugin's map names these categories without listing the individual enum values or object fields.